Rafael's company limits which models its developers can use in Claude Code, over the Anthropic API. He asks for a parallel worker on `opus`, the list blocks that value, and he wonders what the worker will run on.

In Claude Code agent teams, an experimental feature enabled with `CLAUDE_CODE_EXPERIMENTAL_AGENT_TEAMS=1`, Claude Code checks the model it selects for a teammate against any `availableModels` allowlist. The value `opus` is a family alias, naming a model family rather than one version. When such an alias is blocked on the Anthropic API or Claude Platform on AWS, Claude Code runs the teammate on the newest version of that family that the allowlist permits.

This substitution doesn't operate on providers with provider-specific model IDs. There, or when the family has no permitted version, the teammate runs on the lead's model, with `CLAUDE_CODE_SUBAGENT_MODEL` tried first if set.